**Seeing a `409` in our logs from a Claude Tag API call that changes a Bundle credential. Which error codes could that be?**

Among the credential errors, two use `409`: `credential_already_exists` and `credential_host_in_use`. Read `error.details.error_code` to tell them apart.

Credential errors in the Claude Tag API (beta, Claude Enterprise organizations only) come from requests to change a Bundle's credentials, and their statuses break down like this:

- `409`: `credential_already_exists`, `credential_host_in_use`
- `503`: `create_outcome_unknown`, meaning the API couldn't confirm that it added the credential
- `400`: every other credential error, such as `credential_auth_required`, `credential_read_only`, `credential_host_not_allowed` and `credential_host_restricted`

Because one status has several causes, branch on the code rather than on the status alone.